A venture associate reviewing a draft of her firm's weekly deal slide notices that one of the biggest rounds went to a company none of the partners has heard of. A name and a dollar figure will not tell them why it matters.

The funding-digest skill in S&P Global's partner-built plugin, kept in the anthropics/financial-services repository, covers this in Step 4 of its workflow. For any company involved in a significant deal, meaning a large round or a notable shift in valuation, the skill tells Claude to fetch a brief description:

```
get_company_summary_from_identifiers(identifiers=[notable_companies])
```

The description adds context to the narrative. The skill illustrates the result with this line: "The company, an AI infrastructure startup founded in 2021, is expanding into...". The step applies to the companies behind significant deals and comes after the funding rounds have been pulled.